**How to share, find and adapt artifacts on Claude's Explore page**

Explore is a page in Claude, announced in beta on December 9, 2026, where coworkers find artifacts that others in their company have shared, such as dashboards and calculators. The steps below follow a calculator from the person who shares it to the person who reuses it.

*To list a calculator on Explore:*

1. Share the artifact with your company.
2. Keep Show on Explore on.
3. Bear in mind what can travel with a copy. If a coworker makes their own version of your calculator, their version may include your artifact's files, along with any saved data that this coworker is able to see.

*To use a calculator that a coworker listed:*

1. Find the artifact on Explore.
2. If it already does what you need, use it as is.
3. If you want something different, choose Make your own. You get a private copy, and you can change that copy with Claude.

*To browse without logging in:*

Claude also has a public Explore page, in addition to the page for coworkers' artifacts. Anyone can browse it with no login. The exception is geographic: the public page isn't available in the EU or UK.